Halfway through a bulk price update, the owner of an online furniture shop presses cancel. The developer needs wording that tells Claude the update won't finish without throwing away what is known about it.

On the Claude API, an async tool call is ended early with a `failed` result whose `content` has three parts in order: what identifies the work (such as the job ID), any output not yet sent, and a closing text about the unknown outcome.

```json
{
  "type": "tool_result",
  "tool_use_id": "toolu_01",
  "content": "Job 31: 140 of 300 prices updated. This tool call was stopped before it finished. Its outcome is unknown.",
  "status": "failed"
}
```

This block only informs Claude that the call has ended. It does nothing to the job, so prices keep changing until the shop's own code halts the worker that is updating them.